**Undoing an approved normalization**

A plant user who approves a correction to mismatched keys and later wants it reversed can rely on the original spellings still being in the dataset. They are stored in the `_verbatim` columns, and Claude is instructed to point this out in the same reply that names every applied mismatch class and gives its count. The instruction belongs to the approval gates of `data-consolidate`, the skill in Claude for Manufacturing that joins a plant's exports and connector data.